# Nonconformance and root cause in Claude for Manufacturing

Two skills in Anthropic's Claude for Manufacturing plugin divide quality work between them. `ncr-writeup` produces the nonconformance report (NCR), the record that parts failed a requirement. `root-cause-capa` investigates why, and drafts most of the 8D, a corrective action report whose steps are numbered D1 to D8. The plugin is a reference implementation and is not actively maintained.

## Recording the problem

An NCR from `ncr-writeup` is written against the specific requirement that was violated, with a citation to a document and a page. The skill reasons out how many parts are suspect and displays that reasoning. Each suspect part is placed across all five locations, and a location that nobody has checked yet is not allowed to read as clear. While writing, the skill searches earlier NCRs to report whether the problem has occurred before and whether the last fix held. When suspect parts have already reached a customer, it drafts the notification against its contractual clock without being asked.

## Explaining the problem

Before combining anything, `root-cause-capa` checks that the clocks in the plant's systems agree. Sensor history, inspection measurements, maintenance records and prior tickets then go onto a single timeline. If the clocks disagree, the skill refuses to draw a correlation. Control charts and clustering are computed, not judged by eye. The output is a ranked list of candidate causes, each carrying the evidence against it as well as for it, together with the cheapest test that would settle which candidate is right.

## What stays blank

The skill drafts D1 through D5 and D7. It leaves D6 and D8 empty, since those two steps need something to have actually happened before they can be written.